Approval prompts in a construction estimating tool sometimes show up very late or not at all. The agent keeps pricing materials in the background while one request to message a subcontractor sits unanswered. The developer's handler looks for pending approvals only after the session goes quiet.

The session uses async tools, and in Claude Managed Agents (beta) that changes the timing. The agent's other work can continue while a call waits for confirmation, so `session.status_idle`, the event that lists waiting calls once a session has nothing else to do, might never come.

The handler should react to the tool-use event itself (`agent.tool_use`, `agent.mcp_tool_use`, or `agent.custom_tool_use`). When one arrives with `evaluated_permission` set to `"ask"`, prompt the estimator and send a `user.tool_confirmation` with that event's ID in `tool_use_id`. Order is not enforced either: a call that the estimator allows can start while an earlier call still waits.